**`safeguards_storage.none`**

`none` is one of three options under `inference_data_privacy.safeguards_storage`, the attribute of the Anthropic Terraform provider's `anthropic_beta_workspace` data source that says where data retained by Anthropic's safeguards systems goes. It means that the organization's zero data retention applies. This holds even if External Storage is still attached to the Workspace. The parent attribute needs `efs-2026-10-01` in `betas`.

```hcl
data "anthropic_beta_workspace" "example" {
  workspace_id = var.workspace_id
  betas        = ["efs-2026-10-01"]
}

output "none_option" {
  value = data.anthropic_beta_workspace.example.inference_data_privacy.safeguards_storage.none
}
```